**Q: Do I need a special command to start the supplier sourcing skill in Claude for Manufacturing, or can I just ask?**

Ordinary requests are the intended way in. The `supplier-quote-request` skill, which prepares an RFQ (request for quote) for suppliers and follows it to a decision, is meant to be used when someone says things like:

- "source this part"
- "send an RFQ to suppliers"
- "we need an alternate supplier"
- "get quotes on this"
- "who else can make this?"
- "chase the suppliers"
- "compare these bids"
- "we're going with this supplier"

These phrases span the whole event, from starting a search through chasing responses and comparing bids to recording the buyer's choice.